**Q: I bundle the Claude Agent SDK into my TypeScript app and only use `query()` plus a few MCP tool helpers. Is there a lighter import?**

There is, as of version 0.3.282. That release of the Claude Agent SDK for TypeScript added `@anthropic-ai/claude-agent-sdk/core`, a smaller entry point for apps that bundle the SDK. It covers query, the MCP tool helpers, session mutations and `resolveSettings`, which includes what you listed:

```ts
import { query } from '@anthropic-ai/claude-agent-sdk/core';
```

The `core` entry point uses the zod and MCP SDK that you have installed, so your project needs both.